Delay announcements for a ferry line are drafted by a Java service, and a reviewer flags the output line as a copy-paste slip because `.text()` shows up twice. The line is correct for the Anthropic Java SDK, since the two calls are made on different objects.

```java
Message message = client.messages().create(params);
for (var block : message.content()) {
    block.text().ifPresent(textBlock -> IO.println(textBlock.text()));
}
```

A Claude API reply is a list of content blocks, which `message.content()` returns. The first call, `block.text()`, is made on a content block and is followed by `.ifPresent(...)`, so the lambda runs when there is a text block to work with. Inside the lambda that value is named `textBlock`. The second call, `textBlock.text()`, gives the actual wording, which `IO.println` prints. The `IO.println` form comes from the Java quickstart, which needs JDK 25 or later.